# Questions and answers: look-alike Zoom Phone scopes

The answers below follow the granular scopes reference in the Zoom plugin, a Claude plugin in the anthropics/knowledge-work-plugins repository. That file lists the OAuth scope for each Zoom API endpoint.

**Is the account policy scope the same as the shared line group policy scope?**
No. Account policy details are read with `phone:read:policy:admin` or `:master` and updated with `phone:update:policy:admin` or `:master`. A shared line group (SLG) policy has its own resource name, `shared_line_group_policy`.

**Which actions exist for an SLG policy?**
All four do. `phone:write:shared_line_group_policy` adds a policy setting, `phone:read:shared_line_group_policy` gets the policy, and `phone:delete:shared_line_group_policy` deletes an SLG policy setting. `phone:update:shared_line_group_policy` serves two endpoints, one updating the policy and one updating an SLG policy setting. Each ends in `:admin` or `:master`.

**Are phone account settings listed under the policy scopes?**
They are listed separately. "Get phone account settings" uses `phone:read:settings:admin` or `:master`, and "Update phone account settings" uses `phone:update:settings:admin` or `:master`. For both settings and account policy, the Settings group shows read and update scopes.

**Do shared line appearances use the shared line group scopes?**
They sit under a different heading, Shared Line Appearance. The endpoint "List shared line appearances" is paired with `phone:read:list_shared_line_appearances:admin` or `phone:read:list_shared_line_appearances:master`, and it is the only endpoint under that heading.